Aisha is a freelance mobile developer whose computer is bright during the day and turns dark in the evening. Twice a day she reopens the color options in Claude Code and flips them by hand to keep the text readable.

The auto option in Claude Code's theme picker removes that chore. She runs `/theme`, or opens the theme picker in `/config`, and selects auto. Claude Code then detects whether her terminal has a light or a dark background and matches it.

One condition applies. The auto option looks at the terminal's background, so the Claude Code theme follows changes in operating system appearance whenever the terminal itself follows them. The terminal application sets its own color scheme, and Claude Code does not control it, so Aisha's terminal has to switch with the OS for the theme to switch along.